Pattern 4, REST API + RTMS, is one of five patterns in "Retrieve Meeting Details and Subscribe to Events", a guide in the partner-built Zoom plugin in the anthropics/knowledge-work-plugins repository. The guide labels it bot-based real-time media and events. It recommends the pattern for AI transcription, translation, sentiment analysis, meeting recording bots, real-time processing of audio and video streams, and compliance monitoring. Two plugin skills are chained in order, `zoom-rest-api` first and `rtms` second.